The stacked bar on a tabletop-rules assistant's dashboard never reaches the total printed above it. The developer added fresh input to output and left the rest out.

A usage row from the Usage and Cost Analytics API (in beta) splits input tokens three ways: `uncached_input_tokens`, `cache_read_input_tokens`, and `cache_creation`, which holds `ephemeral_5m_input_tokens` and `ephemeral_1h_input_tokens`. An example row for `claude-sonnet-5`:

```json
"usage": {
  "uncached_input_tokens": 1284500,
  "cache_creation": {
    "ephemeral_1h_input_tokens": 0,
    "ephemeral_5m_input_tokens": 215300
  },
  "cache_read_input_tokens": 3200000,
  "output_tokens": 891000,
  "total_tokens": 5590800,
  "server_tool_use": {
    "web_search_requests": 12
  },
  "requests": 4210
}
```

In this row, 1,284,500 uncached input plus 215,300 cache creation plus 3,200,000 cache read plus 891,000 output equals the `total_tokens` of 5,590,800. The bar needs all four segments. The remaining fields, `requests` and `server_tool_use.web_search_requests`, count requests rather than tokens.